**A region-pinned endpoint doesn't have the new model**

A language-learning app calls Claude Sonnet 4.6 through Claude Models on Google Cloud (Google managed). Its original setup pointed at a regional endpoint, one tied to a single region, and nobody has touched that setting since. The developer now wants the tutor to run on Claude Sonnet 5.6 and plans to change only the model.

Changing the model isn't enough here. On Claude Models on Google Cloud (Google managed), regional endpoints don't serve Claude Sonnet 5.6. Requests for that model must go to a global endpoint or a multi-region endpoint, so the developer updates the endpoint configuration together with the model.

This check belongs in a migration from Claude Sonnet 4.6, Claude Sonnet 4.5, Claude Sonnet 4 or Claude Haiku 4.5. An app that already uses a global or multi-region endpoint meets this requirement.